**I decoded a Claude Managed Agents grant and the same `iss_...` string shows up in both `iss` and `tenant`. How are they related, and can I extract meaning from it?**

Anthropic sets both claims in a workload authorization grant (the short-lived JWT sent to your token endpoint; beta, available by request). `iss` is the issuer URL of the customer, meaning the organization that runs the agents, and `tenant` is the ID at the end of that URL:

```json
{
  "iss": "https://identity.anthropic.com/issuers/iss_abcdefghijklmnopqrstuv",
  "tenant": "iss_abcdefghijklmnopqrstuv"
}
```

That ID is opaque, so don't try to read anything from its contents. Compare the whole `iss` URL with the customer issuers you have stored.